The export that Hana built for her logistics team stops partway through long agent sessions. She has been working around it by guessing time windows and stitching the pieces together by hand.

List Events, the Claude Managed Agents beta endpoint that returns a session's events, is paginated. Each response includes `next_page`, an opaque cursor, which means a string to hand back unchanged rather than interpret. Hana passes it as the `page` query parameter on her next request:

```bash
curl -G https://api.anthropic.com/v1/sessions/$SESSION_ID/events \
    --data-urlencode "page=$NEXT_PAGE" \
    -H 'anthropic-version: 2026-10-21' \
    -H 'anthropic-beta: managed-agents-2026-04-01' \
    -H "Authorization: Bearer $ANTHROPIC_API_KEY"
```

Here `NEXT_PAGE` holds the previous response's value, such as `page_MjAyNS0wNS0xNFQwMDowMDowMFo=`. She repeats the call until `next_page` is null, which signals that there are no more results.